# Design note: tracking sessions in the new projects experience

**Goal.** A Claude Enterprise organization wants an internal job that follows activity in the new projects experience, which is in beta for Claude Enterprise organizations, without reading every session on each run.

**Finding the projects.** The Compliance API has covered this experience since November 30, 2026. Its project endpoints mark these projects in two ways: `is_coordinated` is `true`, and the ID begins with `chan_`. The job stores those IDs.

**Listing sessions.** Sessions belonging to these projects come from the remote session endpoints. The remote session list has a `project_ids[]` filter that returns the sessions of the projects named in it. The filter takes only IDs of projects in the new experience, so the job must keep classic project IDs out of it.

**Polling for change.** The remote session list can be limited to sessions with activity since a given time. The job orders by update time and supplies a lower bound:

```
order_by=updated_at&updated_at.gte=<last-run time>
```

Either `updated_at.gte` or `updated_at.gt` can accompany `order_by=updated_at`. The first includes the boundary time and the second excludes it. This design picks `updated_at.gte` and tolerates seeing a boundary session twice.

**Daily totals.** Usage figures come from a different API. The Claude Enterprise Analytics API reports daily usage of the new projects experience here:

```
GET /v1/organizations/analytics/projects
```

The classic project usage endpoint was rejected for this purpose because it reports classic projects only. A dashboard covering both kinds of project has to call both endpoints.